Edge functions on Workers, static sites hosted on Pages, object storage in R2 and an edge SQL database in D1 are four Cloudflare uses that the claude-automation-recommender skill watches for. When a codebase relies on any of them, this skill from the Claude Code Setup plugin in anthropics/claude-plugins-official suggests Cloudflare MCP, an MCP (Model Context Protocol) server listed among its cloud infrastructure options.